The Merchkit plugin for Claude lets users search and inspect their product catalog. They can find products, and also gaps in the data, by SKU, by attribute value or by missing data. According to Merchkit's Claude marketplace listing, this search extends across five parts of the catalog: products, variants, images, vendors and categories.